Posting a free LinkedIn job from Claude can raise a few practical questions. A company or location may have an ambiguous match, a work email may need to be verified, and the user may want to know if the job is live or under review. Resolving those matches, completing work-email verification when required, and showing the job's status are all things the LinkedIn Hiring Pro connector can do.